`resolved` is a list in the follow-up review's structured reply in the Claude Cookbook's scheduled repository reviewer, a Claude Agent SDK recipe in Python. It holds the ids of previous findings that no longer apply. In the recipe's test, a zero guard is added to `app/math_utils.py` between cycles, so the list is expected to contain the zero-guard finding ids, while the config leak in `app/config.py` stays among the current findings.